**What does "(global)" next to a model mean? Bedrock, Europe, Claude Desktop.**

In Claude Desktop on third-party (3P) with Amazon Bedrock outside the US, a model marked **(global)** has an ID that uses the `global.` prefix. With such an ID, AWS can process the model's requests in any Region. If you want requests to stay in your geography, enter an ID with that geography's prefix, such as `eu.`, in `inferenceModels`, the key that lists the models the picker offers:

```json
{
  "inferenceModels": ["eu.anthropic.claude-sonnet-5"]
}
```

Each entry in that list has to be the exact model ID that Amazon Bedrock expects.